# Pre-launch checklist for a Claude structured outputs integration

Structured outputs constrain Claude's JSON to a schema, through JSON outputs or through strict tools (`strict: true`). Run these checks before release. Some rules and limits differ on Claude 5.5 and earlier models.

**1. Search the schema code for map types.** Maps, dictionaries, and records list no keys. The Java and Ruby SDKs raise an error on them. The Python and TypeScript SDKs send a `dict` or `z.record()` field as an object with empty `properties`, which leaves Claude able to return only `{}`.

**2. Replace each map.** For known keys, use a nested Pydantic model in Python or `z.object()` in TypeScript. For keys that can't be known in advance, such as labels found on a scanned form, use an array of pairs:

```json
{
  "type": "array",
  "items": {
    "type": "object",
    "properties": {
      "key": { "type": "string" },
      "value": { "type": "string" }
    },
    "required": ["key", "value"],
    "additionalProperties": false
  }
}
```

**3. Confirm that parsers look up fields by name.** In JSON outputs, required properties follow the order of the schema's `properties`. With most schemas, optional properties can land anywhere, and strict tool inputs have no fixed order.

**4. Match the send rate to the deployment.** A request with a JSON output schema can return a 429 or 529 compilation error before Claude runs. The odds are higher, even when you use just one schema, for requests on Claude Models on Google Cloud (Google managed) or Amazon Bedrock, for organizations with HIPAA readiness enabled, and for workspaces with a customer-managed encryption key. If any of these describes your setup, send those requests more slowly.